**Q: How does the claude-for-legal triage record whether an incoming demand counts as a settlement communication?**

The triage template of the `/demand-received` skill in the litigation-legal plugin has a field called "Settlement-communication framing," and it takes one of four values: labeled, substantively, neither or ambiguous. The field distinguishes a label from substance because, as the template notes beside it, "protection turns on conduct and context, not the label." The classification is not treated as final. It carries an `[SME VERIFY]` flag, meaning it has to be verified against the rule that applies in the forum. Elsewhere the skill identifies that rule as FRE 408 in federal court and the state equivalent otherwise.